`determination_made_at` is the middle of three timestamps in the `supplier-escape-to-alternate-source` chain of Anthropic's Claude for Manufacturing plugin, marking when the supplier-caused flag is raised. The skill says it is the one that gets dropped and the only one that cannot be reconstructed afterwards. Claude is told to say so beside the stamp on every run: "determination_made_at — the middle of the three; this cannot be reconstructed afterwards." Without that line, a later reader would assume the stamp could be backfilled.